**Getting a token to read a federation issuer**

Before retrieving a federation issuer (an external OIDC identity provider registered with the organization) through the Claude API's Get Federation Issuer endpoint, the caller needs an `org:admin`-scoped OAuth access token, since an Admin API key is refused. Two routes supply such a token. A workload identity federation rule can provide it, or the caller can log in with the `ant` command and request the scope:

```bash
ant auth login --scope org:admin
```